A data analyst at an asset manager spends his days with very large files of trades and is regularly asked for projections. Before he proposes a new tool to his manager, he wants to watch it do work that resembles his own, since written descriptions tell him little.

Demonstrations of that kind appear in Anthropic's on-demand webinar "Claude Code in Financial Services: From Analyzing Data to Modernizing Legacy Systems." The session includes live demonstrations of real-world applications, among them how to analyze massive trading datasets, how to create forecasts, and how to migrate legacy COBOL systems to the cloud. The first two match the analyst's daily tasks directly, while the third concerns colleagues who maintain the firm's older systems. Anthropic's technical leaders and its internal finance team lead the webinar.